**Comparing the three writing skills in Content Studio**

TechWolf's Content Studio plugin, listed on the Claude plugin marketplace, has a separate writing skill for each of three formats. All three are described as able to "write or develop" a piece, and they differ in the kind of text they handle.

| Skill | Format | What its description adds |
|---|---|---|
| `write-linkedin-post` | LinkedIn post | "Use ALWAYS for LinkedIn content" |
| `write-blog-post` | Blog post | 800-1200 words, with section structure |
| `write-opinion` | Opinion piece (opiniestuk/op-ed) | Opinion articles, newspaper pieces, similar long-form opinion content |

The LinkedIn and blog skills list the same four activities: writing, drafting, developing ideas into drafts, and editing. Only the LinkedIn skill states its rule in capitals, saying it should always be the one used when those activities concern LinkedIn content.

Length and shape set the blog skill apart. The description of `write-blog-post` calls its output longer-form than LinkedIn and puts the range at 800-1200 words, organized into sections.

For `write-opinion`, the defining feature is genre. Its description names the form with two terms, opiniestuk and op-ed, and says to use the skill when asked for opinion articles, newspaper pieces or comparable long-form opinion content. A long text can thus belong to either of two skills: blog content goes to `write-blog-post`, and an op-ed goes to `write-opinion`.